A marketing head explains an idea in a meeting, waits for the build, and gets something that is never quite what she meant. Andrew Baker, Group CIO at the South African bank Capitec, names the cause in Anthropic's customer case study: "Half the problem of an organization is context transfer," meaning how an idea travels from the person who has it to the engineer who builds it. At Capitec, marketing now arrives with a prototype built in five hours with Claude, and Baker can see exactly what they mean. HR brought him its idea for performance insights the same way, as a working heat map rather than a requirements document. "We now lead with AI-driven prototypes instead of complex business requirements documents," Baker said.